The 20-Skill maximum applies to each Claude API request that uses Agent Skills, which are instruction directories built around a `SKILL.md` file. Some organizational roles call for more Skills than one request supports. Two options are worth considering in that case: consolidate narrow Skills into broader ones, or route requests to different Skill sets according to the type of task being performed.